Reading credentials is a threat that remains when Claude Enterprise uses an MCP tunnel. It refers to Anthropic's content delivery network (CDN) being able to read a credential that you send to Anthropic. Examples are a token for your Model Context Protocol (MCP) server and an OAuth client secret. The tunnel's TLS session protects only the hop between Anthropic and your proxy, and it doesn't prevent this.